At month end a cost accountant needs to know what scrap and stoppages cost each day, what was left out, and where the downtime rate came from.

Three required fields of the pulse day record, the per-site daily row in the claude-for-manufacturing plugin, cover this:

```yaml
loss_usd: { scrap: 412.50, downtime: 1187.50, currency: USD }
rate_source: profile_placeholder
unpriced: ["PN-4402-A scrap, unit conflict each / box12"]
```

`loss_usd` has the shape `{scrap, downtime, currency}`. Its `downtime` is null when unpriced, and its `scrap` is null when no standard cost was available. `unpriced` lists each quantity left unpriced and why; here one part's scrap had a unit conflict. `rate_source` is one of `env_variable`, `profile_confirmed`, `profile_placeholder` or `unset`, and it never holds the rate value itself. In this example she learns that the source was `profile_placeholder`, but not what the rate was.